**Diagnosing a rejected Claude request that has citations switched on**

If the Claude API returns a 400 error right after citations are enabled in existing code, two checks identify the structured outputs conflict. First, look for citations turned on in any user-provided document, whether it arrives as a `search_result` block or a `document` block. Second, look for a JSON schema request. A strict schema has no place for citation blocks mixed in among text, so the pairing is refused. Switching parameter names does not help, since the current `output_config.format` and the deprecated `output_format` each trigger the error.